A language school is building tutoring agents. Its platform engineer wants every agent to draw on one common body of teaching guidance that no agent can alter, while each student's agent keeps and updates its own notes on that student's progress.

Claude Managed Agents supports this arrangement through memory stores, the places where agents' memories are kept as files. A store can be shared across multiple agents with different access scopes, which set whether an agent can only read or can also write. Anthropic's example is an org-wide store that might be read-only, alongside per-user stores that allow reads and writes. Following that pattern, the engineer would put the teaching guidance in a read-only org-wide store and give each student a per-user store with read and write access. Anthropic released memory for Managed Agents in public beta.